curl gets no automatic paging from the Claude Admin API, which lives under `https://api.anthropic.com/v1/organizations/*`. The request below, authenticated with an Admin API key, returns one page of an Anthropic organization's members:

```bash
curl "https://api.anthropic.com/v1/organizations/users?limit=10" \
  -H "x-api-key: $ANTHROPIC_API_KEY"
```

Each additional page takes another request, made with the cursor pagination that the Admin API reference describes.